# Time awareness in a Claude agent team

A lead-and-helpers team is an arrangement in which one Claude agent, the lead, spawns further agents, the helpers, to handle parts of a task in parallel. Left alone, such a team favors thoroughness over speed. The cause is missing information: no agent's context tells it how long the requester has already waited or how long they are prepared to wait. The Claude Cookbook recipe "Multi-agent teams under latency pressure and budgets", published September 18, 2026, is Python starter code that supplies this information.

The mechanism needs nothing beyond the Messages API. A single team clock begins running when the task begins. Before each API call, for whichever agent is about to take a turn, the code adds a short line such as `[elapsed 252s]` to the end of the newest user message. On the first turn that message is the task prompt; on later turns it holds the tool results. Every agent reads the same running clock, and prompt caching is not broken.

A clock reports time without making it urgent, so the recipe adds one of two incentives. That yields three arms for comparison:

1. No clock at all.
2. The clock with latency pressure, a single sentence saying that time matters.
3. The clock with a latency budget, a second number on the clock line.

The recipe describes latency incentives as a newly emerging way to steer Claude. Its default model is `claude-fable-5-1`. The approach has not been fully tested on Claude Opus 5 and earlier models, so the effect may differ when `COOKBOOK_MODEL` names another model.

No task ships with the notebook. The developer provides the tools, the prompts and the question. A short smoke test at the end demonstrates the clock reaching each agent, and a run's own log is enough to confirm that every agent saw it.